**Q: I sent Claude a whole book with `cache_control` set, and `input_tokens` came back tiny. Did the API drop my document?**

A small `input_tokens` value doesn't mean that. Look at the cache usage fields too. The Claude Cookbook prompt caching tutorial (August 14, 2024, `claude-sonnet-4-5`) showed the same pattern with Pride and Prejudice:

- The non-cached call reported 187,363 `input_tokens`.
- The cache-creating call reported 16 `input_tokens` and 187,347 `cache_creation_input_tokens`.

Add 16 and 187,347 and you get 187,363, the full prompt. The tokens written to the prompt cache were reported in their own field rather than in `input_tokens`. Both Claude API calls answered "Pride and Prejudice". On your first cached call, read `cache_creation_input_tokens` alongside `input_tokens` to account for the document.